Swapping two Slack channels' setups sounded simple to a developer at a semiconductor design house: put the verification channel where the layout channel runs, and the reverse. Both requests returned `400`, with different wording:

```text
settings.environment_id: names a restricted runner pool, which an organization owner chooses in claude.ai
```

```text
settings.environment_id: this place runs on a restricted runner pool, which an organization owner changes in claude.ai
```

These are the two messages of a single Claude Tag API code, `runner_pool_restricted`. The API is a beta for Claude Enterprise organizations only. The first message answers a request that would put a channel or workspace on a restricted runner pool. The second answers one that would take it off, with "place" meaning a channel or workspace.

Since the API refuses both directions, the developer asks an organization owner to make both changes in claude.ai.